An electrician asks for a quote based on a video call from three months ago, and also mentions a second call that only her foreman joined. She expects both to be found.

The proposal-builder skill in Anthropic's Small Business plugin lists Zoom's limits so that a missing transcript is not mistaken for an empty call. Zoom access is read-only. It reaches only meetings the owner hosted or attended, which rules out the foreman's call. A recordings list covers a one-month range per request, so history older than that needs a second, earlier request.

When a meeting is not reachable, the skill tells Claude to say which one and to ask the owner for the recording or their notes. The rule is firm: "never build a proposal on a call you could not read."